**Housekeeping requests that fail with a 400**

A hotel's housekeeping app sends guest messages to Claude Sonnet 5.6 and asks for a task record. The developer pasted the record's schema from the hotel system's OpenAPI file, and every request now returns a 400. One property reads:

```json
{"room_note": {"type": "string", "nullable": true, "x-order": 3}}
```

Two keywords here are the likely culprits. On Claude Sonnet 5.6 and Claude Opus 5.6, a structured-outputs request returns a 400 when its schema contains a keyword that isn't part of JSON Schema. `nullable` belongs to OpenAPI, and `x-order` is a custom addition. Structured outputs are the Claude API features that hold replies (`output_config.format`) and tool inputs (`strict: true`) to a schema.

The repair is to drop `x-order` and express the null case with a type list:

```json
{"room_note": {"type": ["string", "null"]}}
```